**Questions and answers about Email List Growth - Automations.app**

*What is it, and how is it installed?*
It is a plugin on the Claude marketplace at claude.com, made up of 16 skills aimed at email list growth. Installation starts from the "Add to Claude" button on its listing page.

*Does adopting it mean changing email software?*
No. The listing says to "Use your existing email marketing tools or optionally try Poptin." Existing tools can stay in place, and trying Poptin is left to the user's choice.

*What writing does the plugin do?*
According to the listing, it drafts signup copy and welcome emails. One skill, `ebook-lead-magnet-builder`, also drafts a lead magnet, which is a resource offered to people in return for subscribing.

*Is that skill limited to ebooks?*
Despite its name, it is not. An ebook is one of several examples given for it, alongside a checklist, a template, a calculator, a swipe file and a mini email course. The skill helps choose the format, drafts the item, and plans how signup and delivery will work.

*Can the plugin show whether an offer works?*
The listing says that it A/B tests offers, which means comparing two versions against each other, and that it measures confirmed subscribers.